**Forcing one setting across every organization**

*Q: I'm a tenant admin for Claude for Government with several organizations under me. I want the same banner in Claude Desktop for everyone, and I don't want owners editing it. Is there a way to enforce that?*

Yes, a tenant administrator can lock a Config value for every organization. For the banner:

1. Switch to the tenant view in the web portal and open Config.
2. Under Appearance, turn on the Claude Desktop banner and enter its text.
3. Choose Must use this value, then save.

In each organization's Config, the banner then shows as locked and cannot be changed there. Nothing has to be pushed afterward, since Claude Desktop checks for changes at launch and while it runs.